"Which buttons do I press to retire this thing?" asks an engineer at a podcast hosting service. Her episode-tagging agent has moved to a newer setup, and the old route to the in-house transcript server is no longer used.

That route is an MCP tunnel, which carries traffic to MCP servers inside a private network and is in research preview on Claude Platform. It is retired by archiving it in the Claude Console, which requires the admin role in the organization:

1. Go to the MCP tunnels page at `platform.claude.com/workspaces/default/resources/mcp-tunnels`.
2. In the workspace picker in the sidebar, select the workspace that holds the tunnel.
3. Open the row menu for the tunnel.
4. Select **Archive**.

She should double-check the row before the last step. Archiving is permanent, and the tunnel stops accepting connections at once.